**Q: How do I tell from a webhook that one of my vaults was created or removed?**

The Claude API's beta webhooks deliver vault lifecycle changes as `BetaWebhookEvent` payloads. Read `data.type`, which is `vault.created`, `vault.archived` or `vault.deleted`. Archiving and deletion are separate event types, so handle both if you track vaults that go away.

All three events have the same data fields: `vault_id`, `organization_id`, `workspace_id` and `id`. The `vault_id` field is the ID of the vault that triggered the event. Prefer it over the `id` inside `data`, which is deprecated in favor of the field named for the resource.

```json
{
  "type": "event",
  "id": "...",
  "created_at": "...",
  "data": {
    "type": "vault.archived",
    "vault_id": "...",
    "organization_id": "...",
    "workspace_id": "...",
    "id": "..."
  }
}
```